**Getting a specific JSON structure, or calling your own functions**

Two different needs in a Claude API application can be met by one mechanism. One developer wants Claude to call a function that runs on the client side, such as a stock price lookup. Another has no function to run and simply wants the model to emit JSON in a chosen structure. Both can define tools: entries in the `tools` parameter, each with a `name` and a JSON schema in `input_schema` that sets the shape of what the model produces.